# Troubleshooting: a Claude span has an unexpected parent or none

These entries cover OpenTelemetry spans from the Claude API and the Anthropic SDK.

**An API `anthropic.sessions.<method>` span has no parent.** The API's `SERVER` span for a Sessions API request takes its parent from the request's `traceparent` header. For a request from the SDK, that parent is the SDK span. Without the header there is no parent.

**The SDK's session span has no parent.** The SDK's `CLIENT` span attaches to the span that is current in your application when it calls the method. If none is current, it has no parent.

**Session traces appear that your code didn't start.** Each authenticated request to a Sessions API endpoint gets an API span. That includes requests that the platform sends on a user's behalf, such as a message sent in the Claude Console or a session that a scheduled deployment starts. Each of these begins a new trace.

**An outcome evaluation outlasts its parent.** For Managed Agents sessions, the childless `INTERNAL` span `anthropic.session.outcome_evaluation` belongs to the `anthropic.session.turn` span of the turn that started the iteration, even if that turn ends first.

**Compaction spans have two different parents.** The API emits the `INTERNAL` span `anthropic.compaction` under the request or turn in which it compacts the context: `anthropic.messages.create` for Messages API requests and `anthropic.session.turn` for Managed Agents sessions.

**A batch trace stops at the API span.** For Message Batches API requests, the SDK and the API both emit `anthropic.messages.batches.<method>`, with the kind and parent that `anthropic.messages.create` has. The SDK span's child is the API span, which has no children.